An art auction catalogue tool passes lot photographs to Claude Fable 5.1 by URL. Its developer notices two things: links are re-signed every hour with no trouble, but after a photographer re-uploads a retouched picture, the conversation fails verification.

Preserved thinking on the Claude API checks the history before each replayed `thinking` block, and for URL-sourced images and documents it compares the bytes, not the URL string. A rotated URL that serves the same bytes is fine. A changed block, or bytes that differ from the first fetch, reports pattern `image_url_resigned` and kind `media_content_changed`.

For a photograph discussed across turns, the tool should send a `file_id` or base64 from the very first request. Converting a running conversation doesn't repair it, because switching an earlier block away from a `url` source is itself an edit.